A developer who wants an iOS or macOS app to talk to the Claude API from the device, without embedding an API key or operating a proxy, needs the app itself to establish trust. That works by having each installed copy demonstrate through an Apple service that it is an authentic, unaltered build of the registered app. Anthropic responds with a short-lived access token for the device and charges the calls to the developer's workspace. The method is called App Attest, and it is reached through the beta Claude for Foundation Models Swift package.